**Which models and platforms support cache diagnostics? We'd like it for Managed Agents too.**

Every model supports cache diagnostics, the stable feature that compares consecutive requests to show why a prompt cache missed. It works through the Messages API (`/v1/messages` with `diagnostics`) on the Claude API and on Claude Models on Google Cloud (Anthropic managed). It is not available in Managed Agents.

A first-turn opt-in with the Python SDK looks like this:

```python
client = anthropic.Anthropic()

response = client.beta.messages.create(
    model="claude-opus-5-6",
    max_tokens=1024,
    cache_control={"type": "ephemeral"},
    system="You are an AI assistant analyzing a large document. <document>...</document>",
    messages=[{"role": "user", "content": "Summarize section 1."}],
    diagnostics={"previous_message_id": None},
)
```

On the next turn, pass `response.id` as `previous_message_id`.